`WithOpenTelemetryTracesContentMode` is the function in the Anthropic Go SDK's `option` package that selects the content mode, a setting of the SDK's OpenTelemetry traces. Its argument is a constant from the same package, such as `option.OpenTelemetryContentModeContent`. The resulting option is handed to `anthropic.NewClient`, so the mode is part of that client's configuration.

```go
client := anthropic.NewClient(
    option.WithOpenTelemetryTracesContentMode(option.OpenTelemetryContentModeContent),
)
```